# Zoom Webinar Calls by Platform: Web, iOS and Android

A team shipping one webinar feature on several platforms meets different names in each version of the Zoom Meeting SDK. The Zoom plugin in Anthropic's knowledge-work-plugins repository shows them in its Meeting SDK webinars reference.

## Joining

The Web SDK treats a webinar like a meeting. After `ZoomMtgEmbedded.createClient()` and `client.init()` with `zoomAppRoot` and `language`, the app calls `client.join()` with `sdkKey`, `signature`, `userName`, `passWord` and `meetingNumber`, which holds the webinar ID. It adds `userEmail`, required for registration, and `tk`, the registrant token, if registration is required.

iOS has a webinar-specific parameter object and method:

```swift
let joinParam = ZoomSDKJoinWebinarParam()
joinParam.webinarNumber = webinarNumber
joinParam.userName = "Attendee"
joinParam.userEmail = "attendee@example.com"
joinParam.webinarPassword = password
joinParam.webinarToken = registrantToken  // If registered

meetingService.joinWebinar(with: joinParam)
```

Android reuses the meeting join API, with the webinar ID in `meetingNo`:

```kotlin
val joinParams = JoinMeetingParams().apply {
    meetingNo = webinarId
    displayName = "Attendee"
    password = webinarPassword
}
meetingService.joinMeetingWithParams(context, joinParams, JoinMeetingOptions())
```

## Raising a hand

In the browser, `client.raiseHand()` and `client.lowerHand()` sit on the main client. The current state is `client.getCurrentUser().bRaiseHand`, and changes show up as `bRaiseHand` in the `user-updated` event payload. On iOS the same two method names belong to the controller returned by `meetingService.getWebinarController()`.

## Q&A on iOS

Questions use a separate controller from hand raising. Listing them with `getAllQuestionList()` is marked for hosts and panelists.

```swift
let qaController = meetingService.getWebinarQAController()
qaController?.askQuestion("What is the pricing?", isAnonymous: false)
let questions = qaController?.getAllQuestionList()
```